**Scoping memo: an async tool agent in C#**

*Request.* Our deployment assistant should keep working while a slow job runs. Async tools on the Claude Messages API allow that: we answer the slow call at once with a `tool_result` whose `status` is `"running"`, declare the wait tool in `tools`, and send the real result when the job ends. The feature needs no beta header of its own.

*Starting point.* The docs tutorial "Build an async tool loop" already has a C# program, one of eight versions alongside Python, TypeScript, Go, Java, PHP, Ruby and Rust. We reach it by adding `?sdk_languages=csharp` to the tutorial's URL. The code is presented in five parts, and we paste them into a single file, first to last.

*Work item 1: errors in our own tools.* The assistant has a quick tool that reads configuration and a slow one that starts a deployment job. The first can throw, and the second can fail to start. Each case should produce a `failed` result for that call, after which the loop carries on. The sample Python async tool loop handles errors this way, but the tutorial's programs leave that step to us for our own tools. Without it, one bad lookup could end the loop.

*Work item 2: the MCP connector.* The second milestone adds the MCP connector. Neither the tutorial's C# program nor the sample Python loop covers it. Server tools, the MCP connector and programmatic tool calling all require the additional cases for requests that include server tools, so we schedule those cases with that milestone.